Onboarding a wflow.com user can be done manually or by means of a template user, and it can span multiple organizations. Onboarding of this kind, together with delegation and the creation, editing or auditing of a role, is handled by one skill that works via the wflow MCP. In the Wflow plugin for Claude, this skill for users and roles is called `user-management`.